Two kinds of things live in Hana's Terraform repository for a veterinary clinic scheduler: company-wide items such as workspaces, and the Claude Managed Agents resources that run inside one workspace. She has been running everything under her admin login and wants to stop.

Anthropic's Terraform provider handles this with two provider blocks, each holding only the access it needs. One block is aliased and carries the organization-level profile. The other is the default block, which has no alias. Any resource lacking a `provider` line falls to the default block.

At a terminal, the default block picks up the active `ant` profile, so that profile should be a workspace login:

```bash
ant profile activate default
```

If Hana has never created a profile called `default`, she signs in to make one instead:

```bash
ant auth login --profile default
```